**Giving a managed agent open-ended MongoDB queries**

Some agents need more than a few predefined database lookups: they need to issue `find`, `aggregate` or `$vectorSearch` queries as the task demands. With Claude Managed Agents, that breadth comes from the official MongoDB MCP (Model Context Protocol) server. It must be self-hosted behind HTTPS, which means operating a server, and it is added to the agent as an `mcp_toolset` with ordinary Managed Agents MCP and vault wiring. The Claude Cookbook recipe on MongoDB Atlas and Managed Agents calls this option Path C, the self-hosted MongoDB MCP server.